Whichever of two clouds your organization already uses, setup on Claude Platform has two phases: you build a bucket along with its key and roles in your own account, and after that you link them through the Claude Console. The bucket may be on Amazon S3 or on Google Cloud Storage. Once connected, it acts as customer-owned storage for the Enterprise Frontier Safeguards (EFS) beta.